An IT department builds a help desk agent on Microsoft Foundry (hosted on Azure). Provisioning a virtual desktop takes minutes, and employees should be able to ask other questions during the wait. A colleague suggests Claude Fable 5.2 after seeing it mentioned for Foundry.

The feature in question is async tools on the Messages API: the application marks the provisioning call `status: "running"` in its first `tool_result` and reports the outcome later. Foundry's two hosting options have different lists. Hosted on Azure, async tools work with seven models: Claude Opus 5.5, Claude Opus 5, Claude Opus 4.8, Claude Sonnet 5.6, Claude Sonnet 5.5, Claude Sonnet 5 and Claude Haiku 5.5. That list has no Fable or Mythos models and no Claude Opus 5.6. Microsoft Foundry (hosted on Anthropic) supports 14 models, Claude Fable 5.2 included. Staying on Azure hosting means choosing among the seven.